A video production studio gives its Managed Agents session a custom tool, meaning one that the studio's own Rust client executes, for generating thumbnails. The tool is a synchronous function that decodes frames and holds its thread until it finishes. The developer wants the client to go on reading session events while the thumbnails render, and wonders whether `tokio::spawn` is the right place for it.

For Managed Agents (beta, under `client.beta()` in the Rust SDK), slow tools and approvals belong outside the loop that calls `stream.try_next()`, because an inline loop answers one call at a time. The choice depends on the code. Blocking code, such as this decoder or an approval prompt that waits synchronously for terminal input, goes into `spawn_blocking`. Other slow work goes into `tokio::spawn`. When the decoder finishes, send its output with `BetaManagedAgentsEventParams::user_custom_tool_result(id, output)`.